Some failing tests are expected when a developer first runs the evaluation for generating SQL from natural language in Anthropic's claude-cookbooks repository. The authors set the difficulty on purpose, describing the evaluation as designed "to be moderately challenging." The suite in question is the Promptfoo evaluation kept in the `evaluation/` folder of the Text-to-SQL with Claude cookbook.